To tell users what a Claude 4 or later model is working on during its thinking, an app can request brief status lines instead of the thinking summary. Three things are needed: the request must stream, it must carry the beta header `thinking-display-titles-2026-12-01`, and `thinking.display` must equal `"titles"`. This Claude API beta feature is called thinking titles.